**Q: Our Claude org has no review step for skills, yet the one I just published isn't showing up for my coworkers. Shouldn't it be there already?**

Security scanning is one thing to check. On Team and Enterprise plans where review isn't required, clicking "Publish to org" sends the skill to the organization's library, where it is available for everyone in the organization to install.

If your organization has security scanning turned on, though, the skill isn't listed for other people until it passes the scan. That usually takes a few minutes, so a short gap between publishing and your coworkers seeing the skill is expected in that setup.